The head of operations at a hospital group has been told that getting an automated assistant working on the organization's own systems takes half a year. She is looking for evidence that anyone delivers sooner. Anthropic's case study on Tribe AI, a startup that builds AI products and agents on Claude for large companies in fields including healthcare, gives a comparison. It reported that Tribe's customers got a production agent running in their environment in about one month, down from six. The case study also says Tribe proves things on itself first, then brings those patterns to customers along with deep AI expertise. She brings the number to her planning meeting as what Anthropic's case study reported about Tribe's customers, with the word "about" kept in.